**Claude token count, Python SDK. Minimal example?**

Create an `anthropic.Anthropic()` client and call `client.messages.count_tokens` with the model, an optional system prompt and the messages:

```python
import anthropic

client = anthropic.Anthropic()

response = client.messages.count_tokens(
    model="claude-opus-5-6",
    system="You are a scientist",
    messages=[{"role": "user", "content": "Hello, Claude"}],
)

print(response.json())
```

The printed result for this request on `claude-opus-5-6` looks like this:

```json
{ "input_tokens": 14 }
```

The `input_tokens` value is the total number of input tokens for the request, estimated before anything is sent for message creation. Pass the model you actually plan to use, because tokenizers differ between Claude model generations.